**Q: A colleague told me that anything our company sends to Claude ends up as training data by default. We're looking at Enterprise Frontier Safeguards and I'd like to know if that's true.**

That isn't correct. Anthropic does not train Claude models on enterprise data without explicit permission.

Retention is a separate question, and it is the one Enterprise Frontier Safeguards (EFS) addresses. EFS, in beta, is Zero Data Retention (ZDR) for eligible organizations that use Claude's most capable models: Anthropic doesn't retain your prompts and responses, and Sealed Safety Data is written to storage you own. On training, the condition is explicit permission, and without it enterprise data isn't used to train Claude models.